While debugging one thread of an agent session, Marcus guessed its streaming URL by copying the session-level pattern and adding `/events/stream`. He also went looking for a way to post input at the thread level.

The Anthropic Python SDK's beta resource `client.beta.sessions.threads.events` reads the events of a single thread in a Managed Agents session, and it has two methods. `list` calls GET `/v1/sessions/{session_id}/threads/{thread_id}/events`. `stream` calls GET `/v1/sessions/{session_id}/threads/{thread_id}/stream`, with no `events` segment, and returns `BetaManagedAgentsStreamSessionThreadEvents`.

```python
past = client.beta.sessions.threads.events.list(thread_id, session_id=session_id, **params)
live = client.beta.sessions.threads.events.stream(thread_id, session_id=session_id, **params)
```

`client` is the SDK client, `params` holds request parameters, and `session_id` is keyword-only. No `send` method exists on thread events. That method belongs to the session level, as `client.beta.sessions.events.send(session_id, **params)`.